Study Duration and Participant Duration are separate rows, the eleventh and twelfth, in the Synopsis produced by the clinical-trial-protocol skill of Anthropic's anthropics/healthcare repository. Study Duration lists the enrollment period, treatment/intervention period, follow-up period and total study duration, all in months. Participant Duration lists a screening period of up to X days, a treatment period and a follow-up period in weeks or months, and the total participation duration in months.